**Self-test: creating a session in Claude Managed Agents**

The exercises refer to this TypeScript code, in which `tools` holds the agent's tool entries:

```ts
const agent = await client.beta.agents.create({
  name: "Coding Assistant",
  model: "claude-opus-5-6",
  system: "You are a helpful coding agent.",
  tools,
});
const session = await client.beta.sessions.create({
  agent: agent.id,
  environment_id: environmentId,
  async_tools: { type: "enabled" },
  title: "Hello World Session",
});
console.log(`https://platform.claude.com/workspaces/${workspace}/agents/sessions/${session.id}`);
```

**1. Which session fields could be deleted without breaking the request?**
`async_tools` and `title`. Only `agent` and `environment_id` are mandatory. The unused `resources`, `initial_events`, `vault_ids`, `budget` and `metadata` are optional as well.

**2. The program currently needs another call to send the first message. How can that call be avoided?**
Add an `initial_events` array to the create request. Its events are sent at creation and handled in the order given, which merges creation and the first send.

**3. One run needs different skills, and other sessions must be unaffected. What changes?**
Replace `agent.id` with `{type: "agent_with_overrides", id, version?, ...}` and supply `skills` there. The same form handles `model`, `system`, `tools` and `mcp_servers`. The override lasts for that session alone, and `version` may be left out.

**4. What is the printed link for?**
It opens the session live in the Console, which saves parsing the event stream during development.

**5. Can `workspace` be read from `session`?**
No, the response has no workspace field. The value `default` is correct only for an API key in the organization's Default workspace. Otherwise take the workspace's ID from the Console URL bar or from your own configuration.